Twelve weather lookups, one after another, make a farm irrigation planner sluggish: each field's forecast goes back to the model before the next one is requested. The developer wants one script to fetch them all and hand back only the fields at risk.

Programmatic tool calling does this. Claude writes code that calls the developer's tools inside a code execution container, and the model is not re-sampled between those calls. Two checks come first. The feature works only on select Claude models, so the developer picks a listed one such as Claude Sonnet 5.6. Claude Haiku 4.5, for example, lacks support. The request must also go through the Messages API, which is the API that carries the feature on every supported platform. It needs the code execution tool at version `code_execution_20260120` or later.